**Near top-model quality on long agent runs at lower token rates**

Coding agents, computer use and multistep research pipelines share a pattern: they run over many turns, most of those turns are mechanical, and the result depends heavily on the quality of the plan. A faster, cheaper model (the executor) can generate most of the tokens at its own rates and turn to a more intelligent model (the advisor) for strategy, landing close to advisor-solo quality. Claude Platform offers this arrangement as the advisor tool, which is in beta on the Claude API.